To get a report of where shipped screens and open pull requests depart from a design system, give Claude Cowork five instructions. Have it review the screens and PRs in the working folder against the system. Have it list every departure from tokens, components, spacing or interaction patterns for each item. Ask it to rate severity, to propose the system-compliant fix, and to skip whatever already matches. Together these make up the recommended design system drift review prompt.